**Does every tool call show up in my traces?**

*I've worked with tracing for years, so I assumed that each call made in a Claude Managed Agents session (beta) gets its own OpenTelemetry span. I was going to count spans to get total calls in sessions that use async tools. Any catch?*

Yes, the assumption doesn't hold for every call. With async tools, a call that has no event has no OpenTelemetry span either. Any such call is absent from your trace, so a span count leaves it out and can't be relied on as a total of all calls.

Scripts are missing from the trace in the same way, since a script has no span. Spans that do appear for calls the API runs are children of the turn span in which those calls run.